Web fetch handles two kinds of content at a specific URL on Claude Platform: webpages and PDF documents. For a webpage, the Claude API retrieves the full text content. For a PDF, the API returns base64-encoded data and processes it just as it would a PDF attached directly to the request. One category is excluded for now: websites that are dynamically rendered with JavaScript are currently not supported by the web fetch tool.